**Can I detect refusals by testing whether `stop_details` is non-null?**

Only on requests that don't enable Resumable Messages. In the Claude Messages API, a response with `stop_reason: "refusal"` (Claude declined to respond) carries a `stop_details` object that identifies the policy category that triggered the refusal. For every other stop reason, `stop_details` is `null`. The Resumable Messages beta is the exception: when a request enables it, every response has `stop_details`, and the object's `type` repeats the `stop_reason` value. A null test would then flag ordinary responses as refusals. Checking `stop_reason == "refusal"` first and reading `stop_details` afterward for the category avoids that mistake.